CONTRIBUTING-skills.md, the contribution template in Anthropic's single-agent-loop-kit repository, places skills and tools outside the central agent team's ownership. Each skill, together with its eval, belongs to the domain team, and one named person is responsible for it. Tools are assigned by a different rule: a tool belongs to whichever team owns the API behind it. The template is meant for setups in which many teams contribute to one agent.